**Q: What's the difference between `--init` and `--maintenance` in Claude Code? I tried to use them with a normal interactive `claude` launch.**

Both flags are for print mode only, so they belong on a `claude -p` command and not on an interactive launch. Each one runs your Setup hooks before the session begins. They differ in the matcher, which determines the Setup hooks that run: `--init` runs those with the `init` matcher, and `--maintenance` runs those with the `maintenance` matcher.

```bash
claude -p --init "query"
claude -p --maintenance "query"
```

In both commands the hooks run first, and the session with your query follows.